Dana, a platform lead at an online retailer, asks for a ready pattern: when the company's screening function errors out, unvetted employee extensions to Claude Code must stay unloaded.

The place for it is the company's policy mod, a JavaScript plugin whose `plugin.register` hook decides whether another mod (a plugin running code inside Claude Code) loads. With the check in a function named `checkMod`, `hooks/register.js` gets a `.catch` handler:

```javascript
export function register(on) {
  on('plugin.register', checkMod).catch(async ($, e, next) => {
    if (e.tier !== 'user') return next(e)
    if (e.provides && !next.called) return next({ ...e, provides: { ...e.provides, modules: [] } })
    return { refuse: 'Acme policy check failed, so this mod was not loaded' }
  })
}
```

The first line lets organization and built-in mods through. The second, using `e.provides` (v2.1.326 or later), stops the unchecked mod but not its whole plugin. The last line refuses in the remaining cases. Any other hooks, such as audit hooks, stay in `register`. The pattern covers a throw; Dana shouldn't count on it for a check that exceeds its time limit.